A recruiting software vendor already routes one staffing agency's traffic through a Claude Platform workspace tied to that agency's user profile, known as a linked workspace. The agency has registered its own bucket. The vendor's developer drafts a runbook with two calls: one to hook up the storage, and a later one to change the review setting.

What she is doing is turning on Enterprise Frontier Safeguards (EFS) in an existing linked workspace, which is possible as long as it isn't on Legacy zero data retention (Legacy ZDR). The work goes through the Admin API, with a credential that can attach storage. Attaching the bucket and turning off Anthropic Human Review belong in one request, so she merges the two calls.

Beforehand she reviews what turning on EFS changes and, because the workspace carries traffic, when and where Access Transparency turns on.